**Q: I expected OpenTelemetry spans from the Anthropic PHP SDK, but none appear for my Claude requests. Is tracing even supported, or must I write middleware for it?**

Tracing is supported, and you don't need custom middleware to create the spans. The condition is that your application registers an OpenTelemetry tracer provider. Once one is registered, the Anthropic PHP SDK emits a span for each request it sends.

If you see nothing, first confirm that the application actually registers a tracer provider, since span emission depends on it. Getting those spans into your observability platform is a separate step, covered in the guide "Set up OpenTelemetry with the Anthropic SDK."